**My screenshots sit inside a `document` block's content in a Claude request. Should the no-resize setting go on the document wrapper?**

Put it on each nested image. The `document` block doesn't accept the `transformations` field, but an image block inside a document's content accepts it like any other image block:

```json
{
  "type": "image",
  "source": { "type": "base64", "media_type": "image/png", "data": "..." },
  "transformations": { "oversized_image": "error" }
}
```

With `"error"` set, that image is rejected rather than resized. PDFs are a different matter: their pages are rasterized (turned into images) server-side at dimensions you don't control, and the `document` block offers no such setting to change that.